An AI security server for Inference hooks (the HTTPS service Anthropic calls for verdicts in Claude Enterprise organizations) has to be hosted where Anthropic can reach it. That means an `https://` URL on port 443 and a publicly routable host. Its certificate must validate against the public CA trust store. Addresses in private, loopback, or carrier-grade NAT ranges are refused at connect time.